**Q: My site is mostly articles. I assumed bot blocking only helps with media files, so is there nothing similar for keeping text out of Claude web search?**

There is. You're probably thinking of the method where robots.txt rules block media files from Anthropic's search partners, and that one does apply just to images and video. Disallowing Anthropic's bots is listed as a separate option for site owners who want to block or remove a website from Claude web search, and it applies to all content types, so your articles are covered. Anthropic provides instructions for disallowing its bots, and you should follow those when setting it up.